A qualitative researcher has a backlog of recorded interviews stored in Speak AI. She remembers that one participant said something sharp about pricing, but she can't recall which session it was, and she wants the exact wording for her report.

The Claude plugin marketplace on claude.com lists a plugin for this kind of work. It is called Speak AI, and the company Speak AI makes it. According to its listing, the plugin lets users search transcripts, summarize meetings, extract quotes, create clips, and manage Speak AI media, all through MCP.

Those functions map onto her problem directly. Transcript search locates the interview where pricing came up, and quote extraction pulls out the participant's words. Should she want the passage as a short excerpt for a presentation, clip creation covers that. The plugin's marketplace page is at https://claude.com/marketplace/plugins/speakai.